A chat bot for a film crew's equipment desk relays an agent's pending actions to a supervisor, who answers three of them at once. The developer must decide which identifier to send back. In Claude Managed Agents, a pause under the `always_ask` permission policy, or an `auto` call that pauses, is answered with a `user.tool_confirmation` event. Its `tool_use_id` is the event ID (`sevt_...`) of the triggering `agent.tool_use`, `agent.mcp_tool_use` or `agent.custom_tool_use` event, and never a `toolu_` ID.

```json
{ "type": "user.tool_confirmation", "tool_use_id": "sevt_abc123", "result": "allow" }
{ "type": "user.tool_confirmation", "tool_use_id": "sevt_def456", "result": "deny", "deny_message": "Use the weekend inventory file" }
```

All of the supervisor's answers can travel in one `events` request. The optional `deny_message` reaches the agent as the rejected tool result. Confirming an event whose `evaluated_permission` is not `"ask"` returns a 400.